**Four anti-patterns in Compliance API paging code**

Anthropic's Compliance API splits long lists in two ways: cursors (`after_id` and `before_id`, returned as `last_id` and `first_id`) and page tokens (`page`, returned as `next_page`). These habits break clients of one or both.

**Decoding the cursor.** Cursors and page tokens are opaque strings with an unstable internal format, and code that parses one will break without notice. Return the value exactly as it arrived, for instance with `--data-urlencode "after_id=$LAST_ID"`.

**Reading `after_id` as "later in time".** The parameter means the next page in result order, and the endpoint's sort order decides which way in time that goes. The Activity Feed sorts newest first, so `after_id` leads to older activities. Chats and chat messages use the same cursor parameters but sort oldest first.

**Waiting for `has_more` on session endpoints.** Local and remote session endpoints never return that field. They page with `page` and `next_page`, and the walk ends when `next_page` is `null`. Sessions are listed newest first, while session messages come oldest first by default.

**Restarting from page one after every error.** A 5xx, a timeout, or a network error leaves your position where it was, and a cursor or token from a successfully returned page stays valid, so repeat the request with the same value. Long pauses on the local session endpoints are the exception. For local session messages, the `page` tokens of a walk (one pass through the pages) expire 24 hours after its first page, and past that point you restart without `page`. The local session list still accepts an older token, but re-evaluates it against the current retention boundary and can skip sessions. Complete either walk within 24 hours.